**Serializer swap: keys get sorted and integers gain a decimal point. Problem for thinking blocks?**

*After we changed JSON libraries, an old tool input in our Claude API history went from the first form to the second:*

```json
{"city": "Oslo", "days": 1}
```

```json
{"days": 1.0, "city": "Oslo"}
```

Neither difference fails the check. Preserved thinking runs a prefix check on the thinking blocks you send back, to verify that the conversation preceding each block is unchanged. JSON key order is not something it cares about, and `1` and `1.0` count as the same. A raw text diff of two request bodies will highlight both changes, but they are noise for this purpose and can be left out of your list of suspected causes.